**Is there a `routing` or `endpoint_type` setting for Claude on Bedrock?**

*I've searched the client options for a switch between worldwide and single-geography routing and found nothing. What am I missing?*

No separate switch exists. On Amazon Bedrock's `bedrock-runtime` endpoint, the prefix on the Claude model ID picks the routing:

```text
global.anthropic.claude-opus-4-6-v1   # global endpoint
us.anthropic.claude-opus-4-6-v1       # US regional endpoint
```

A global endpoint routes requests dynamically to regions with available capacity and carries no pricing premium. A regional endpoint, also labelled CRIS, guarantees routing through a specific geography. It costs 10 percent more than global on Claude 4.5 and later models outside AWS GovCloud. Endpoint types vary by model, so confirm that your model offers the prefix you want.